**Artifact preview origin and end-user attribution settings in Claude Desktop**

Two settings reached Claude Desktop's managed configuration on 2026-07-21 with v1.24012.0. The origin of the iframe that previews artifacts was set by a string named `userContentRendererUrl`. End-user attribution was a boolean named `enduserAttribution`, with a lowercase "u" that v1.25927.0 (2026-08-04) corrected to `endUserAttribution`, still accepting the old form but logging a configuration warning for it. Neither key was nested in the JSON shape of v1.24012.0: they were top-level, as were the strings `deploymentDisplayName` and `deploymentDisplaySubtitle`.

```json
{ "enduserAttribution": false, "userContentRendererUrl": "<string>" }
```